**Q: I work in an immigration clinic. I assume the legal-clinic plugin has a default number of days for immigration court responses?**

It doesn't. For a typical response or motion before the Executive Office for Immigration Review (EOIR) or immigration court, the federal plausibility bands in the legal-clinic plugin (Anthropic's claude-for-legal repository) give no universal default. Timing follows the Notice to Appear (NTA) or the order, and the note reads "Read the order; do not assume."

Two other immigration rows do have rough ranges. The asylum one-year filing rule is put at about 1 year from most recent entry (8 USC § 1158(a)(2)(B)), and exceptions exist. An EOIR motion for reconsideration is put at about 30 days after the final order (8 CFR § 1003.23(b)(1)), to be confirmed.